**Saving an approve or reject verdict from the fraud review agent**

Once the fraud review agent in the Claude Cookbook (Claude Managed Agents, MongoDB Atlas) has a final answer, it must send the `transaction_id`, a `decision` of either `approve` or `reject`, and its `reasoning`. It may add a numeric `confidence`, an array of strings called `risk_factors`, a boolean `escalated`, and a `recommended_decision`. The Python handler stores the verdict and confirms it:

```python
return {"recorded": True, "decision_id": decision_doc["decision_id"]}
```

The custom tool that accepts these inputs is `record_decision`.